Ravi's scheduled review job prints whatever the agent says as it works, yet the morning log is nearly empty even though the review found problems.

His agent asks the Claude Agent SDK for Python for a schema-shaped reply through `output_format`. In the Claude Cookbook's scheduled repository reviewer, pinned to `claude-sonnet-5`, such a structured-output run usually emits little prose, perhaps a line or two before its tool calls. Both recorded cycles streamed only tool calls. The reviewer therefore logs findings from the reply's payload, the `structured_output` of the final `ResultMessage`, rather than from streamed text.

It also caps each printed block so that one long reply cannot flood a scheduled log:

```python
TEXT_LOG_CHARS = 400

def clip(text):
    printable = "".join(char if char.isprintable() else " " for char in str(text))
    flat = " ".join(printable.split())
    return flat if len(flat) <= TEXT_LOG_CHARS else flat[:TEXT_LOG_CHARS] + "..."
```

The trailing `...` visibly marks any line that was cut.